**Tool search and skills: what each one holds back**

Tool search and skills are the Claude API's two ways of deferring input tokens, meaning that content enters the context only when it is needed. Tool search holds deferred tool definitions outside the model's context until Claude loads the ones it needs. Skills apply the same idea to instructions. Deferral has a possible price: it can add a call, and the model may use turns fetching material that it used to read inline. An eval on the workload shows whether the change is worth keeping.